Text selected in the VS Code editor can be added to the messages a user sends to Claude Code. People who would rather keep their editor selection out of those messages got a way to stop it in Claude Code 2.1.300, through a new VS Code setting named `claudeCode.attachSelection`.